**An N+1 query, as recorded in a workshop's mock incident**

Anthropic's "Ship Your First Managed Agent" workshop, in the GitHub repository anthropics/cwc-workshops, is built around an on-call dashboard for a fictional e-commerce stack. Its folder `memory-seed/incidents` holds mock incident records for that stack. One of them, `2026-02-11-INC-2101-cart-n-plus-one.md`, is titled "INC-2101: cart p99 latency (2026-02-11)". The incident is made up, and it serves as a compact example of a database performance bug called the N+1 query.

An N+1 query is a pattern in which code issues a separate database query for each item it handles instead of fetching the items together in one batch. The symptom in INC-2101 is p99 latency, the 99th-percentile response time, which only the slowest one percent of requests exceed.

The record blames commit 5d0c7aa, a refactor. Before that commit, the cart code fetched `cart_items` with a batched query. The refactor moved the query inside a per-cart loop, and the record states the result in a single sentence: "One query per request became one query per item." Cart p99 latency suffered as a result.

The way the fictional team noticed the bug follows from its cause. A query that runs inside a loop shows up as the same line again and again for a single request. In INC-2101 the repeated line was this one:

```sql
SELECT ... WHERE cart_id = ?
```

It appeared 10 to 20 times per request id. The repetition began at the deploy timestamp, which tied the change in query behaviour to the deploy.